No attached user profile, no cloud provider in between, and Enterprise Frontier Safeguards serving the organization's own use instead of being offered to its customers: a workspace on Claude Platform must meet this whole list if agent sessions are to run while Anthropic Human Review, the review of safety findings by Anthropic's team, is off. Meeting it still doesn't enable dreams in that workspace. The service that imposes these limits is Claude Managed Agents.